**Q: Can Anthropic bill us for the Claude usage that happens in Tines 3B?**

Yes, through linked billing, which Tines 3B supports and which is in beta. There is one condition: Anthropic must bill your Claude Platform organization directly. If it does, you can link that organization in Tines 3B, and Anthropic then bills you for the Claude usage there. Linked billing covers the Claude usage only; any subscription that Tines 3B charges is billed separately.